**Is Claude Code limited to a few partner integrations like Sentry and Linear, or can it use other remote MCP servers?**

It isn't limited to those two. According to Anthropic's announcement of June 18, 2025, Claude Code can be integrated with any remote MCP server, meaning a vendor-run server that exposes tools and resources for Claude Code to use. Sentry and Linear appear in that announcement as examples. Anthropic also described the ecosystem of servers as growing, and said this growth means new capabilities are constantly coming online.